A film post-production house has a crew-onboarding form with a dropdown for "license level", and its developer can't find where to send that value. He also worries that a busy week of hiring could quietly raise the company's Claude bill.

On Claude Enterprise plans that draw members from a finite seat pool, the dropdown has no use. An invite created with the Admin API's `POST /v1/organizations/invites` automatically takes a seat from the lowest tier that has availability, and the API accepts no tier parameter.

The invite won't trigger a purchase either. When no seat is free, the request fails with a 400 error instead of buying one. The form should report the failure to whoever runs the plan. That person adds seats through the organization's plan management, and the form then retries the invite.